A team behind a chat-style coding helper for an IDE notices that its bill per finished task is higher than for its overnight batch agent, though both run on Claude Opus 4.8. The difference is expected. The overnight agent is autonomous and asynchronous: it receives a single user turn and works alone. The IDE helper is interactive and synchronous, with many user turns, and in that setting Claude Opus 4.8 tends to spend more tokens, mainly because it reasons more after each message from the user.

The additional reasoning buys something. Over long interactive coding sessions it can improve long-horizon coherence, instruction following and coding capability. The team should therefore read the higher count as a trade between tokens and those possible gains.